**Annotated listing: a headline request through Claude's Message Batches API (Java SDK)**

This listing submits one request for asynchronous processing, waits, and reports how many requests succeeded. The variable `client` is a configured SDK client.

```java
import com.anthropic.models.messages.batches.BatchCreateParams;
import com.anthropic.models.messages.batches.MessageBatch;

MessageBatch batch = client.messages().batches().create(BatchCreateParams.builder()
    .addRequest(BatchCreateParams.Request.builder()
        .customId("request-1")
        .params(BatchCreateParams.Request.Params.builder()
            .model("claude-opus-5-6")
            .maxTokens(16000L)
            .addUserMessage("Write a headline about a new city bike lane")
            .build())
        .build())
    .build());

while (!batch.processingStatus().equals(MessageBatch.ProcessingStatus.ENDED)) {
    Thread.sleep(60_000);
    batch = client.messages().batches().retrieve(batch.id());
}
System.out.println("Succeeded: " + batch.requestCounts().succeeded());
```

**Imports.** Both classes come from `com.anthropic.models.messages.batches`. Code that goes on to read results adds `MessageBatchIndividualResponse` from that package and `StreamResponse` from `com.anthropic.core.http`.

**Submission.** Three builders nest inside the `create(...)` call, which returns a `MessageBatch`. Read from the inside out, they describe the message settings, then the request with its custom ID, then the whole batch.

**Waiting.** `ENDED` marks a finished batch. The status value is an instance of a class and not a Java enum constant, which is why the condition calls `equals`. Each pass assigns the freshly retrieved object back to `batch`.

**Counting.** `batch.requestCounts().succeeded()` reads the number of successful requests from the `MessageBatch` itself.

**Reaching the headline.** The reply text comes from the individual result. Given one `MessageBatchIndividualResponse` named `response`, `succeeded()` holds the reply of a successful request, and the reply's content is a list of blocks:

```java
response.result().succeeded().ifPresent(ok ->
    ok.message().content().forEach(block ->
        block.text().ifPresent(text -> System.out.println(text.text()))));
```